A ski resort's operations team is sorting its Claude jobs to see which ones need special handling. The season playbook is longer than one request can output. The avalanche-drill scenario pack runs longer than one request is given time for. The staffing agent sometimes stops partway through a tool call at the end of a long response. The daily snow-report blurb is two sentences and always completes.

The first three jobs match the cases for Resumable Messages, a Claude API beta feature (header `resumption-2026-10-08`) that continues a paused assistant turn in a later request by means of a resumption token. It fits when a turn needs more output than one request allows, when it needs more time than one request allows, and when long responses break off mid-sentence or mid-tool-call. The blurb is not the target: the feature is intended for long responses, and short ones might get no token.